**Q: My coding agent runs for an hour or more per job and burns millions of tokens. Is there an effort level meant for that?**

Yes, `xhigh`. Effort is the Claude API setting for how many tokens the model spends, and `xhigh` provides extended capability for long-horizon work: agentic and coding tasks that run over 30 minutes with token budgets in the millions. The level above it, `max`, serves another purpose. It gives absolute maximum capability, with no constraint on token spending except the output token limit, for tasks that need the deepest possible reasoning and most thorough analysis. Claude 4.7 and later models support both levels. These descriptions are a general guide, so follow your model's own effort recommendations where they differ.